To debug a flaky launch script, Tomás added lines that print every variable and the cloud API key it uses. He assumed the output vanished once the script finished, since nobody watches it run.

His script is the `spawn-runner` hook of a Claude Code self-hosted environment, a public beta feature on Team and Enterprise plans. The orchestrator, the subcommand that polls Anthropic for spawn requests and runs the hook for each, captures what the hook prints: both stdout and stderr appear in the orchestrator's log. Secrets must therefore stay out of both streams, and Tomás should remove those debug lines. The same care covers the contents of `CLAUDE_RUNNER_WORK_ORDER_FILE`, the signed work-order JWT, and `CLAUDE_RUNNER_ACCOUNT_EMAIL`, neither of which should be logged. For tracing a request, `CLAUDE_RUNNER_SESSION_ID` and `CLAUDE_RUNNER_ATTEMPT` are meant for logging.